**Q: I'm new to this. To make setup smoother, can I put an API key and our internal hostnames in my MCP Server Card so clients connect with no extra steps?**

Don't do that. An MCP Server Card, the metadata document that describes a remote Model Context Protocol server, is public by design and is served over HTTP as a publicly accessible, read-only document.

SEP-2127 (created 2026-01-21) says servers MUST NOT include any of the following in a card:

- credentials
- internal network topology
- proprietary logic
- user-specific or session-specific data

Your API key is a credential, and internal hostnames expose network topology. Keep the card to public information, such as the server's `name`, `version` and `description`, its remote transport endpoints, and the protocol versions it supports.